**`BetaDialogDismissed` and `BetaNavigationRefused` stay outside `browser_state`**

`BetaDialogDismissed` and `BetaNavigationRefused` go into a driver's `state_changes`, but they aren't API state changes. The beta browser toolset in the Python and TypeScript SDKs therefore reports them to Claude as text outside the `browser_state` block. All refused navigations share one line, and that line includes no URL. The first three dismissed dialogs get a line each, and any others are reported as a count. With five dialogs dismissed, Claude reads three lines and a count covering the remaining two.